Building an Excel projection and scenario model for an equity research initiation report starts from company financial data, which can arrive in three forms: a public company's latest 10-K filing from SEC EDGAR, a private company's financial statements or available estimates, or historical financials that the user has already extracted. Prior company research (Task 1) can add business context but is not required. These are the prerequisites of Financial Modeling, Task 2 of Anthropic's initiating-coverage skill in the financial-services repository, whose detailed instructions sit in `references/task2-financial-modeling.md`.